**Questions and answers on Claude Sheets availability**

*Which plans get Claude Sheets?*
According to Anthropic's entry in the Claude changelog, Claude Sheets, the spreadsheet that Claude builds from a chat request, became generally available and was rolling out on all plans. The Free plan was explicitly included.

*Does it switch on automatically for Enterprise customers?*
For some of them. Anthropic announced that on Enterprise plans Claude Sheets would turn on by default on January 6, and that this applied to eligible organizations that hadn't chosen a setting. An organization that had already made a choice falls outside that description.

*How does an organization find out whether it can use Claude Sheets?*
The Help Center lists which organizations can use it.

*Does it work with Claude Data?*
Yes. The same announcement said that Claude Data can now read data in Claude Sheets.

*Did the spreadsheet itself gain anything at general availability?*
It did. Anthropic listed pivot tables, filter views, more functions and room for larger sheets as additions that came with the release.

*Where is this recorded?*
The Claude changelog entry is titled "Claude Sheets is now generally available," with Claude as the product and Artifacts as the feature.